**Which Infor M3 status numbers does the Claude for Manufacturing plugin care about? I assume deleted lines are dropped from the totals.**

That assumption is correct: records with status `90`, meaning deleted, are out of every count. The plugin's ERP connector file, `shared/erp-connectors.md`, lists the codes by record type. For order lines, `66` means delivered, `77` means invoiced and `90` means deleted. For purchase orders, `75` means put away and `85` means invoiced. Invoiced therefore has a different number on each record type, `77` on an order line and `85` on a purchase order. The skills key their status logic on these codes, since M3 can return a status as a number or as a name.